There is nowhere to put the address. Wei is registering tour operators for an itinerary-writing app and wants Anthropic to notice when two operators share a contact email.

A Claude Platform user profile (the record for one end customer) has no field for an email address. It takes `external_user_details.email_hash`, which Wei computes with a function he chooses. Along with `name_hash`, it lets Anthropic see which of his profiles share a name or email address. He picks SHA-256 for this Python SDK code:

```python
import hashlib

def digest(value):
    return hashlib.sha256(value.strip().lower().encode()).hexdigest()

client = anthropic.Anthropic()

profile = client.user_profiles.create(
    external_user_details={"email_hash": digest("Ops@Example.com ")},
)
```

Only values computed the same way match. Every profile needs the same function and the same treatment of case and whitespace, so Wei routes all hashing through this one helper.